Complaints about a museum's visitor app come in two kinds. Some guests say the exhibit captions load slowly, and others say the itinerary planner stalls halfway. The captions are Messages API requests, the planner runs as Managed Agents sessions, and both go through Claude Platform on AWS. The developer can't see where the time goes in either.

Claude Platform on AWS offers OpenTelemetry tracing for both the Messages API and Managed Agents, on all models, so one feature covers both complaints. OpenTelemetry is a vendor-neutral standard that records each request as a trace, broken into steps called spans. The traces appear in the team's existing observability platform and help debug failed or slow requests. To read one planner thread as a transcript, he groups spans by `gen_ai.conversation.id`, the session thread ID, and sorts them by start time.